**Annotated timeline: one session of a test-fixing agent on the Claude API**

This timeline follows a coding agent through a single session and notes which Claude API mechanism applies at each moment.

**Session start.** The harness sets up prompt caching in two parts. It places one explicit breakpoint on the static system prefix, and it relies on top-level automatic caching for the conversation tail. The second part applies only where automatic caching is available.

**Early turns.** Claude runs the test suite repeatedly. Each run leaves a long tool result in the transcript, along with thinking that has already served its purpose.

**Stale output builds up.** Context editing takes effect. It clears tool results and thinking blocks according to thresholds the developer can configure. Nothing is summarized; the stale material is removed. The effect is limited to this session.

**The operator changes a rule.** The team freezes the payments module and wants the agent to leave it alone. Editing the system prompt now would invalidate the cache, so the harness appends `{"role": "system", ...}` to `messages[]`. The cached prefix is untouched and no beta header is required. This step is possible because the model in use supports mid-conversation system messages; it would not work on a model that lacks that support.

**A simple sub-task appears.** A batch of failure logs needs grouping by error type, which a cheaper model can handle. Switching the session to that model would invalidate the cache. The harness spawns a subagent on the cheaper model for the grouping and keeps the main loop on its original model. In a Managed Agents deployment, the subagent would be a `multiagent` roster entry.

**Session end.** The system prompt and the main loop's model are the same as they were on the first turn.